**Q: I'm new to Claude Code and my company runs it through Amazon Bedrock. Is there any guided setup, or do I have to work out the AWS part alone?**

There is a guided path. Claude Code 2.1.92 added an interactive setup wizard for Amazon Bedrock. You reach it from the login screen by selecting "3rd-party platform". The wizard then takes you through four stages: AWS authentication, region configuration, credential verification and model pinning. So in one flow you sign in to AWS, set the region, have your credentials checked, and pin the models that Claude Code will use.